Hosting the API, the agent loop, the storage and the sandboxes all on your own infrastructure means running the entire Claude Managed Agents service yourself, an option named Self-hosted Claude Managed Agents. A narrower need is to have just the agent's tool calls execute on infrastructure you own, with Claude remaining on Anthropic's side. That narrower need is met by a different feature, self-hosted sandboxes.